An output cap of 16,384 tokens, applied to each turn of a plain API agent loop, ended many attempts in Anthropic's internal repository-task benchmark, and few of those attempts went on to pass. Claude Opus 5.5 had 66 attempts ended by the cap, and 1 of them passed. Claude Fable 5.1 had 117, of which 9 passed. Claude Fable 5.2 had 226, of which 20 passed.